With an agent and an environment (the container template) already created in Claude Managed Agents, the next step is to run that agent in a session. A TypeScript program passes the agent's ID as a string, which selects the latest version, along with the environment's ID. It can also add a title and enable async tools, so that the agent reads messages while its tool calls are in progress. The beta method that takes these values is `client.beta.sessions.create()`:

```ts
const session = await client.beta.sessions.create({
  agent: agent.id,
  environment_id: environmentId,
  async_tools: { type: "enabled" },
  title: "Hello World Session",
});
```